The final call to Claude on Amazon Bedrock, made after the requested tools have run, requires two inputs. One is the complete message history in the order user → assistant → user: the question, Claude's tool request, and the tool results. The other is the original set of tool schemas. The Claude Academy Bedrock course passes both through its Python `chat` helper, with `messages` as the history and `get_current_datetime_schema` describing the tool:

```python
text, parts = chat(messages, tools=[get_current_datetime_schema])
```